The MCP Enterprise Interest Group charter lists four non-binding discussion outputs for the Model Context Protocol community, each with the status Planned. The Enterprise Pain Points Catalog has a target of Q2 2026. Three more are targeted for Q3 2026: Healthcare & Compliance Use Cases (PHI, BAA), where PHI is protected health information and BAA is a business associate agreement; Enterprise Auth Requirements, as input to the Authorization IG (Interest Group); and a Gateway Deployment Patterns Document.